One failure during plugin creation is repaired by switching endpoints instead of retrying. It occurs when a Claude Enterprise organization's new plugin comes into existence while its registration stays incomplete. Because the plugin is already there, repeating the create call is ruled out. The recovery is to take the identical files and add them as a new version of the plugin whose ID appears in `details.plugin_id`. The Plugins API signals this case on `POST /v1/organizations/plugins` with a `503` carrying `registration_pending`.